**API controls**, reached through **Security > Access and data control** in the Google Admin console, offers three routes for allowing the Claude Console app of Claude Models on Google Cloud (Anthropic managed). For a new app, click **Manage App Access**, then **Configure new app**. For an app already listed under **Configured apps**, point to it and click **Change access**. For an app someone has requested, click **Apps pending review**, point to it, and click **Configure access**. Each route continues to the same **Scope** and **Access to Google data** choices.